A gym-class booking bot runs on `claude-opus-5`. Its browser code blocks navigations to sites outside the gym's domain and closes pop-up alerts automatically, but nothing tells Claude that either thing happened.

In the beta browser toolset of Anthropic's Python and TypeScript SDKs, the driver (a subclass of `BetaAbstractBrowserToolset20260801`) reports both events in the `state_changes` of its state report, returned by `_browser_state` (TypeScript: `browserState`). It adds one entry for each navigation its request hook blocked and one for each native dialog it dismissed.

In Python, with `kind` and `message` holding the dialog's details:

```python
anthropic.tools.browser.BetaNavigationRefused()
anthropic.tools.browser.BetaDialogDismissed(kind=kind, message=message)
```

In TypeScript the same entries are plain objects:

```typescript
const refused = { type: "navigation_refused" };
const dismissed = { type: "dialog_dismissed", kind, message };
```

The refused-navigation entry is written with no arguments, while the dialog entry carries its kind and message.